The `onboarding` skill in the Claude for Manufacturing plugin separates vendors from approved suppliers, stating that "the ERP holds vendors, not approvals." Where the plant's ERP is NetSuite or Infor M3 and its connector is live, Claude is told to read the vendor list and ask only which vendors are approved for what. The skill also has Claude request the plant's existing standard clause list and approved supplier list as documents instead of rebuilding them in conversation, on the reasoning that those lists exist and somebody in purchasing has them.